**Q: Claude on Bedrock: who processes the data?**

AWS does. With Claude on Amazon Bedrock, Claude is served by AWS, so AWS stays the sole data processor. Anthropic's webinar "Enterprise Transformation with Claude on AWS: Paths to Production" says this matters in three situations: regulated industries, strict data residency (rules about where data must be kept), and VPC-isolated workloads, meaning workloads confined to a virtual private cloud.

Claude on Amazon Bedrock is one of four paths to Claude on AWS that the webinar presents. The other three are Claude Platform on AWS, Claude Enterprise in AWS Marketplace, and Claude Desktop on Amazon Bedrock.